**Default availability of Code in Claude Desktop on 3P**

Code, the embedded Claude Code interface in Claude Desktop on third-party (3P), is on by default. An administrator doesn't have to enable it for users to get it. Choosing who gets Code therefore means deciding which devices should go without it, and turning off Code in the configuration that is deployed to those devices.